An indie game writer, Sunniva, made her dialogue stranger and more original, and playtesters said they felt further from the characters. She then tried AI help on side quests and sensed the balance move again. She had been treating each quality of her writing as a dial she could turn independently.

Claude Academy's Creative Value Lens lesson, part of the AI Fluency for Creative Work course, explains why that approach misleads her. The lens has three dimensions: Expression (the experience the work produces), Connection (the relationship it facilitates), and Distinctiveness (what makes it unlike any other work). These dimensions push and pull on each other, and introducing AI into creative work changes them. Sunniva should therefore look at all three together after a revision, and look again once AI enters her process, without assuming that her earlier assessment still holds.